**Claude Tag: blocked-action explanations and reply speed**

Claude Tag received two improvements in the Claude Code 2.1.268 release notes (September 10, 2026). When an action was blocked, Claude began saying which of three things had stopped it: a permission check, its own decision to confirm first, or missing access. Reply speed also improved, because Claude ran several read-only lookups at once, such as searching Slack, reading a thread and finding people, instead of one after another.